A job shop owner gets two requests on one morning. One buyer wants a larger run of a part already quoted, and another wants the same part in a different alloy. She wonders which costs move in each case.

According to the `quote-build` skill in Anthropic's Claude for Manufacturing plugin, the two changes have different effects. A quantity change means setup re-amortizes across the new quantity, so the setup cost is spread over the new number of parts. A material change means a new price at a new date, a new scrap allowance, and possibly a new routing.

For both requests the skill tells Claude to re-run the affected cost buildup lines rather than adjust the total, and then show the diff against the prior revision. A hand-patched total loses these effects and leaves a cost-basis sheet that no longer reconciles with the quote's front page.